A "Publish to org" submission in Claude, on Team and Enterprise plans whose organization requires review, shows one of three statuses: pending, changes requested (with the reviewer's note), or published. While the submission waits, you can keep using and editing your copy of the skill, and you can withdraw the submission. When the skill is approved, you get an email.